**What should our intake form ask so we set up EFS user profiles correctly on Bedrock?**

Three questions catch the special cases for Enterprise Frontier Safeguards (EFS) on Amazon Bedrock. A user profile is the record that identifies an end customer to Anthropic.

1. Do they already have a user profile that they'll keep? Mark that profile as eligible instead of creating one.
2. Do they buy API access from you? Set the profile's access type to `passthrough`.
3. Do they serve Claude to their own customers? Use two user profiles, because only their internal use gets EFS.

Settle these before onboarding, since a Bedrock project that is linked to one profile can't move to another.